**Can my gateway just pass the usage call through upstream?**

*Our LLM gateway is mostly a proxy: whatever Claude Desktop sends, we forward to the model provider. I figured `GET /api/oauth/usage` could take the same route and save us writing a handler.*

Don't forward it. The point of that request is to show one user their own limits under **Settings > Usage** in Claude Desktop, and a model provider's answer isn't about that user.

Handle the path at the gateway. You have two proper responses. Either answer `200` with a JSON body holding that user's `limits`, identifying the user from the credential Claude Desktop sends as `Authorization: Bearer`, or answer `404` to show no limits. If you don't want to build the handler, `404` is the simple choice.